Designing home renovations, finding sales prospects, working on business plans, building exercise and meal plans, and planning kids' birthday parties are all projects that people have brought to a single AI product. The list covers work tasks as well as personal ones, and it comes from Stephen Chau, who offered these as just some examples. Chau is a co-founder of Cove, the Claude-powered visual workspace where users collaborate with AI on such projects.